**Q: I build one offboarding tool that several companies run. For most of them, removing a Slack channel fails until Claude is switched off, but at one company it went straight through with Claude still active. Bug?**

Probably not. In the Claude Tag API (beta, for Claude Enterprise organizations only), a removal request usually needs Claude off in the channel. One kind of organization is exempt: one with a restricted compliance configuration, such as zero data retention. Such an organization can't turn Claude off through the API, so its removal request removes the channel even while Claude is on. Check whether that company has such a configuration. If it does, what you saw is expected, and your tool shouldn't assume that Claude being on will block a removal there.